An e-learning platform has a working stream handler that assembles lesson documents Claude passes to a custom tool. The maintainer wants those documents to arrive sooner, but he fears that a faster mode would bring new event types and a rewrite of his parser.

Eager input streaming in the Claude API, enabled with `eager_input_streaming: true` on a user-defined tool, keeps the event sequence identical. A tool call still opens with `content_block_start`, continues with N `input_json_delta` events carrying input fragments, and closes with `content_block_stop`.

Two things differ. The timing changes, because fragments stream as they are generated instead of waiting for each parameter to be complete. The validation guarantee changes as well, because the API no longer buffers and validates the parameter first. His event handling can stay as it is, and the work to add is a check of the assembled input against the tool's schema before the lesson tool runs.